**Briefing: AllTrails in the Claude marketplace**

AllTrails is an outdoor exploration platform, and it has a plugin listed in the Claude marketplace at claude.com/marketplace/plugins/alltrails. The listing carries the tagline "Find your next hike" and a link labeled "Add to Claude," which opens in a new tab.

**What the plugin is for.** The stated purpose is to let users find their next outdoor adventure with AllTrails directly in Claude.

**How the listing describes the platform.** It calls AllTrails "the world's most popular and trusted outdoor exploration platform." That phrase is the listing's own characterization. Two figures accompany it:

- More than 500,000 curated trails, which come with reviews, photos and ratings.
- A community of over 90 million trail-goers (written "over 90+ million" on the page), from whom those reviews, photos and ratings come.

Both numbers are given as lower bounds rather than exact counts. The first measures trails and the second measures people.

**The range of outings.** According to the listing, AllTrails helps people discover new places and connect with the outdoors, and it describes the span of outings as running "From local walks to bucket-list adventures." The tagline names hiking specifically, while the description uses broader terms such as outdoor adventure and outdoor exploration.